**Q: Someone told me the Claude certification was called a "first" among AI labs. First at what, and who made that claim?**

A: The claim came from Vishaal Gupta, President of Enterprise Learning and Skills at Pearson, the company that Anthropic works with to deliver Claude certification exams. In Anthropic's July 23, 2026 certification announcement, Gupta said: "Anthropic has built the first proctored certification among AI labs that uses the same trusted infrastructure for skills, credentials, and verified outcomes that Pearson uses across professional licensure." Proctored means that the exam is taken under supervision. The "first" is his characterization, and it refers specifically to a proctored certification among AI labs that runs on this Pearson infrastructure.